Strict tool use in the Anthropic Python SDK is enabled with `"strict": True` inside a tool passed to `client.messages.create`. This request to `claude-opus-5-6` defines a `get_weather` tool whose inputs follow its schema: `location` is a required string, `unit` is limited to two enum values, and `additionalProperties` is `False`.

```python
client = anthropic.Anthropic()

response = client.messages.create(
    model="claude-opus-5-6",
    max_tokens=1024,
    messages=[{"role": "user", "content": "What's the weather like in San Francisco?"}],
    tools=[
        {
            "name": "get_weather",
            "description": "Get the current weather in a given location",
            "strict": True,
            "input_schema": {
                "type": "object",
                "properties": {
                    "location": {"type": "string"},
                    "unit": {"type": "string", "enum": ["celsius", "fahrenheit"]},
                },
                "required": ["location"],
                "additionalProperties": False,
            },
        }
    ],
)
print(response.content)
```